Choosing among alternative shapes of a Claude Managed Agents parameter in Go comes down to filling one field of a struct. In the example, `OfLimited` picks limited networking, and the boolean inside is wrapped by `anthropic.Bool(...)`, much as a string value would be by `anthropic.String(...)`.

```go
anthropic.BetaCloudConfigParamsNetworkingUnion{
    OfLimited: &anthropic.BetaLimitedNetworkParams{
        AllowMCPServers: anthropic.Bool(true),
    },
}
```

`OfCloud` and `OfString` work likewise on their own types. The Anthropic Go SDK gives such structs names ending in `Union`, with variant fields named `Of...`.